**Beginner question: can one Claude reply contain both a sentence and a tool call, or is it always one or the other?**

Both can appear together. In the Messages API the assistant's `content` is an array of blocks, and Claude often comments on what it's doing before it calls a tool. With `tool_choice` at `auto` on a model such as Claude Opus 5.6, you might receive:

```json
{
  "role": "assistant",
  "content": [
    {
      "type": "text",
      "text": "I'll help you check the current weather and time in San Francisco."
    },
    {
      "type": "tool_use",
      "id": "toolu_01A09q90qw90lq917835lq9",
      "name": "get_weather",
      "input": { "location": "San Francisco, CA" }
    }
  ]
}
```

The `text` block holds the commentary, and the `tool_use` block holds the call's `id`, `name` and `input`. Forced tool use differs: on models that accept it, such as Claude Opus 5, the response starts with the `tool_use` block.